**Troubleshooting: the new Claude model doesn't sound like the one that was retired**

*Symptom.* After switching from a deprecated Claude model to a newer one, replies are longer or shorter than you like, or the tone feels different.

*Adjust the behavior.* Talkativeness and tone can be shaped at three levels: within a single conversation, within a project, or across your entire account. Think of this as giving feedback to the new model. In a conversation, that can be as direct as writing, "Please keep answers shorter and more informal."

*If you need the adjustment for an ongoing body of work.* Use a project. Projects in Claude are a means of personalization that can hold custom instructions for Claude along with custom context, and they can help the new model understand and adapt to your needs and preferences.

*If you can't name what is missing.* Ask Claude to review some of the conversations you appreciated most and to craft instructions for itself based on them. You supply the examples, and Claude puts the qualities into words.

*If it still isn't the same.* These measures have limits. They aren't perfect, and they go only so far toward preserving or replicating the unique experience of interacting with one particular model. Anthropic recognizes that losing access to a model carries costs for many users, most of all for those who personally valued that model's character or capabilities. It aims to provide resources, tools and guidance that keep those costs as low as possible and smooth the transition.